**Where a session's `Authorization` header is forwarded**

A Claude Code session's own `Authorization` header is forwarded by the self-hosted Agent Proxy only to the host the request is addressed to. A program in the session can therefore present a sign-in it is able to read, such as a `.netrc` entry or a command-line tool's token, to an allowed HTTPS host. The proxy passes the sign-in on when it adds no saved credential for that host. Certain Anthropic and GitHub hosts are exceptions where the header is removed.